During the last breach, a retailer's incident commander waited for analysts to pull logs and write summaries before she could decide whether to isolate a server. Her CEO now asks whether people should simply be taken out of the process. Anthropic's Zero Trust for AI agents guide advises against that. Attackers can probe defenses, adapt techniques and exfiltrate data faster than analysts respond, but the guide's answer is to move humans off the bookkeeping and onto the decisions.

In practice, evidence collection, enrichment, correlation and documentation get automated. Humans keep the containment calls, the disclosure calls and the customer-communications calls. The guide states the rule plainly: "Human decision speed during an incident should never be rate-limited on evidence collection or write-ups." The commander keeps her authority and stops waiting on paperwork.